Enterprise custom roles for Claude are the roles an organization on an Enterprise account defines and edits in its admin settings. According to an entry in Anthropic's claude.com changelog titled "Enterprise custom roles now cover cloud sessions and Remote Control," these roles now extend to two Claude Code features: cloud sessions and Remote Control. As a result, Owners can control access to both features by role. The entry is filed under the IT and admins department and applies to the Enterprise account type.